**I set a custom `ANTHROPIC_BASE_URL` for Claude Code. Would that, or my model choice, explain missing MCP skills?**

Either could. MCP skills, the skills an MCP server delivers to Claude Code, aren't supported with a custom `ANTHROPIC_BASE_URL`, with `apiKeyHelper`, or with `ANTHROPIC_AUTH_TOKEN`. Unless you use a cloud provider, you need a direct connection to Anthropic with feature flag fetching on. Cloud providers such as Amazon Bedrock have their own endpoint requirement instead.

On the model side, you need a Fable model, or Claude Opus 4.8, Sonnet 5, Haiku 5.5, or later. Confirm too that Claude Code is v2.1.331 or later.